A slow tool call in Claude Managed Agents is still bound by its time limit even when the agent isn't held up by it. Turning on the async tools beta moves the waiting to a script, short code that the agent writes to call tools, and leaves the limit in place. One category of calls is exempt from keeping that limit: those that run as MCP Tasks.